The Claude Console handles the federation rules that OAuth callers of the Admin API cannot write. In Workload Identity Federation (WIF), a federation rule binds an identity provider's issuer to a service account and carries an `oauth_scope`. When that scope is neither `workspace:developer` nor `workspace:inference`, as with `org:admin` or `workspace:manage_tunnels`, the rule has to be created in the Console, and later edits to it are made there as well.